To print an agent's replies and exit when its turn ends, a Python client for Claude Managed Agents (beta) follows this order: open the stream, submit the `user.message` with `client.beta.sessions.events.send`, then walk through the incoming events. Replies arrive as `agent.message`, and the exit condition is an idle status whose stop reason is `end_turn`. With `task` as your prompt string, everything sits inside `client.beta.sessions.events.stream(session.id)`:

```python
with client.beta.sessions.events.stream(session.id) as stream:
    client.beta.sessions.events.send(
        session.id,
        events=[{"type": "user.message", "content": [{"type": "text", "text": task}]}],
    )
    for event in stream:
        if event.type == "agent.message":
            for block in event.content:
                if block.type == "text":
                    print(block.text)
        elif event.type == "session.status_idle":
            if event.stop_reason and event.stop_reason.type == "end_turn":
                break
```